**Q: A colleague told me the Bloomberg Law plugin for Claude only covers federal courts. Is that right?**

No, your colleague is mistaken. The Bloomberg Law plugin for Claude gives access to both federal and state court dockets, the records that courts keep of their cases. Its listing in the Claude marketplace describes this collection as "market-leading," which is the listing's own characterization of it. The access comes from connecting Claude to Bloomberg Law MCP, and the plugin lets users search those dockets across cases, parties, courts, judges, filings, and keywords.